**Any side effects from "Allow all" hosts?**

*To save time I want to click Allow all under Allowed network hosts in Claude for Government. It just opens up the network, and nothing else changes, correct?*

It can change more than that. **Allow all** adds `*` to the list of hostnames that tools may reach, which permits every host. On macOS and Linux there is a second effect: Claude Desktop then does not turn on the sandbox for shell commands in Code sessions, as long as **Allowed workspace folders** is set to **Any folder**.

**Any folder** is the default for that setting, which controls the folders members can pick as a project folder. If you haven't changed it, clicking **Allow all** leaves Code session shell commands on those systems unsandboxed.